**Q: My worry with hooking Reply.io up to Claude is that it archives a live sequence without asking me. Could that happen?**

According to the listing for Reply.io MCP for Claude, Claude asks first. The listing states: "Claude checks with you before high-impact actions like archiving a sequence or changing its owner, so nothing big happens without your OK." Archiving a sequence and changing a sequence's owner are the two examples it names. That statement is the listing's description of how Claude behaves when using this plugin, and it concerns high-impact actions specifically, so it is not a promise of a check before every action.